An SRE named Anjali deploys everything as pods and has no long-lived machine on which to drop a file. She needs to ship a traffic-filtering script alongside her proxy container.

Claude Code's self-hosted Agent Proxy supports this in Kubernetes for its request hook, the executable named `request` that can block or answer requests before Anthropic checks them. Anjali takes three steps:

1. She adds `SELF_HOSTED_AGENT_PROXY_HOOKS_DIR` to the pod spec's `env`, naming the hooks folder.
2. She makes that folder in the image.
3. She mounts the hook into the folder from a ConfigMap marked `immutable: true`, as the one file `request`, with `subPath: request` and `defaultMode: 0755`.

The mode includes the execute bit, which matters because the proxy refuses to start if `request` isn't a regular file with an execute bit.